Halfway through planning a concert season, an orchestra manager finds that her assistant still replies but can no longer open the sheet-music catalog or the musicians' calendar, and each new message adds two errors to the log. The assistant runs on Claude Managed Agents (beta), both services are Model Context Protocol (MCP) servers, and an organization admin has just turned off the MCP connector in the Claude Console.

Sessions that already exist are not ended by that switch. They continue without their MCP tools, and at the start of every turn they emit one `mcp_connection_failed_error` for each MCP server, which explains the pair of errors per message. The same error type also covers network errors and timeouts, so the admin's setting is worth confirming. Amazon Bedrock does not have this Console setting.